# Retrieving a CMEK External Key Config in the Claude API

An organization on the Claude API keeps each CMEK (customer-managed encryption key) configuration in an `ExternalKey` object, also called an external key config. The Get External Key endpoint reads one of these configs:

```
GET /v1/organizations/external_keys/{external_key_id}
```

A call names one config by its ID and returns that single config from the caller's own organization.

## Inputs

The request has one path parameter, `external_key_id`. It is a string that holds the ID of the External Key, and its maximum length is 2048. The `anthropic-version` header is also a string, and on this endpoint it is optional.

## Output

The response is an `ExternalKey` object, which is the CMEK external key config that belongs to the organization making the call.

## Scope and immutability

External key configs are scoped to the organization rather than to a workspace. This matches the URL, where the config sits under `/v1/organizations/`. A workspace relates to a config by attaching to it.

Attachment has a lasting consequence. As soon as any workspace references a config, the provider fields of that config become effectively immutable. The reason is decryption: data that has already been encrypted needs the config in order to be decrypted. A single referencing workspace is enough to trigger this, so an administrator who retrieves a config that a workspace already uses should treat its provider fields as fixed.